A Foundry resource is the wrong place to create user profiles or a sign-in app for Claude. Both jobs belong on the Claude API: profiles get created there, and the app is created in an organization on the first-party Claude API. The two features that Claude in Microsoft Foundry leaves out here are Signing in with Claude and the user profile endpoints under `/v1/user_profiles`.